`platform_federation_rule_workspace_added` and `platform_federation_rule_workspace_removed` are two activity types in the Claude API's compliance feed, `GET /v1/compliance/activities`. The first records that a federation rule was enabled for a workspace. It includes `federation_rule_id`, the tagged ID of the rule, and `workspace_id`, the tagged ID of the workspace the rule was enabled for. The second records that a federation rule was disabled for a workspace.